# Mapping Entra token claims to Anthropic federation settings, field by field

A federation issuer tells Anthropic which token signer to trust, and a federation rule states which claims a token must carry to be exchanged for Claude API access. For a pod on Azure Kubernetes Service (AKS) using Entra Workload Identity, both can be checked against one decoded token. That token must be the Entra-issued one, fetched from a pod labeled for workload identity, since the rule does not evaluate the Kubernetes-projected file. Its shape matches a managed identity token:

```json
{
  "iss": "https://login.microsoftonline.com/<TENANT_ID>/v2.0",
  "sub": "9f8e7d6c-1a2b-3c4d-5e6f-...",
  "aud": "<APP_ID>",
  "oid": "9f8e7d6c-1a2b-3c4d-5e6f-...",
  "tid": "<TENANT_ID>",
  "azp": "<IDENTITY_CLIENT_ID>",
  "ver": "2.0",
  "exp": 1775527120
}
```

- **`ver` comes first.** The value `2.0` means the v2.0 settings below apply. A token with `1.0` needs different settings.
- **`iss` maps to the issuer's `issuer_url`.** The two strings must be exactly the same, including the `/v2.0` ending.
- **`aud` maps to the rule's `audience`.** This is also an exact comparison. In a v2.0 token it is the client ID of the app registration that represents the Claude API.
- **`oid` maps to the rule's claim match.** It holds the user-assigned managed identity's Object (principal) ID, which `az identity show --query principalId -o tsv` prints. `sub` carries the same value.
- **`azp` depends on the version.** A v1.0 token stores the client ID under `appid` and not under `azp`. Any rule that requires a claim missing from the token fails on every exchange.

The corresponding `match` block of the rule is:

```json
{
  "audience": "<APP_ID>",
  "claims": {
    "oid": "9f8e7d6c-1a2b-3c4d-5e6f-...",
    "tid": "<TENANT_ID>"
  }
}
```